While reviewing a colleague's pull request, Hannah, a senior engineer at a training company, sees a debugging line that writes every incoming button click to a log file in full. The code belongs to a Zoom chat bot that signs people up for workshops over several steps, and the logged data includes attendees' names and email addresses. She wonders whether to flag it.

She should. The team-chat skill of the partner-built Zoom plugin, found in Anthropic's knowledge-work-plugins GitHub repository, lists two pitfalls for multi-step workflows built on the Zoom Chatbot API, and one of them reads: "Avoid storing PII in logs." PII stands for personally identifiable information, meaning details that identify a particular person.

Hannah asks her colleague to remove the names and addresses from the log line and to record only non-personal details, such as which step of the workflow was reached.